**Briefing: paging criteria in the On-Call Kit**

*Principle.* The `ONCALL.md` template in Anthropic's On-Call Kit states that deterministic alerts page humans directly, always, with Claude kept out of the detection path.

*What the criteria are for.* They have two jobs. Claude draws on them when it proposes deterministic rules, namely starter rules for new services and tuning proposals after incidents. They also set page-severity for Claude's own triage findings, such as a correlation discovery or an unalerted symptom. Rule 3a of the kit's `CLAUDE.md` requires a log of every page or no-page decision.

*Format.* The criteria fill a four-column table written in plain English on purpose, so a judgment clause like "not during a known deploy window" is acceptable. The template's worked example describes a fictional webshop CI team, and adopters are told to replace every value:

| Signal | Page when | Sustain | Exempt when |
|---|---|---|---|
| pipeline error rate | >2% | 5 min | inside a posted deploy window (see Deploy windows) |
| merge-queue p90 wait | >45 min | 15 min | merge wave: >30 commits/hr AND latest trunk build finished green |
| executed-test count | drops >10% vs last good build | 1 build | never |
| trunk blocked by the auto-revert system | any | 30 min | never |

*Two lessons in the example.* The test-count row has no exemption because a green pipeline that runs fewer tests is a coverage incident, not a quiet day. The merge-wave exemption demands a finished build, since an unfinished green build proves nothing.

*Below the line.* Whatever is observed without tripping the criteria is written to `lessons.md` and read in the morning sitrep, or situation report (`CLAUDE.md` rule 3).